**Q: I heard Jamf only gave Claude to its developers. Is that right?**

No. According to Anthropic's customer Q&A with Jamf, the company rolled out Claude Enterprise across all 16 of its departments. Jamf is a large North American software company that manages and secures Apple devices for more than 70,000 customers worldwide. Engineering enters the story at the next step. After the company-wide Claude Enterprise rollout, Jamf's engineering team found Claude Cowork, the product that lets Claude work with local files and complete tasks autonomously. The team then started replacing its spreadsheets and checklists with guided, reusable workflows built in Cowork.